A platform engineer named Wen reviews each tool before the developers at her logistics company adopt it. Her question about a proposed link between Claude Code and the company's GitLab projects is how the two actually communicate, and whether the route is one that GitLab itself provides.

The GitLab plugin for Claude Code uses GitLab's official MCP API, which is GitLab's own interface rather than an unofficial one. The plugin's marketplace listing says the integration uses this API "for reliable, native access to the platform." That description of reliability is the listing's claim, and Wen records it as such in her review. In practice, a developer installs the plugin and authenticates with a GitLab account, and can then work with repositories, merge requests, pipelines, issues and wikis through that integration.